**From the file names, I take it that the shell tool in Anthropic's computer-use-best-practices quickstart is sandboxed and that file editing happens in a scratch directory. Is that accurate?**

Both readings are correct. In the `computer_use/tools/` directory of this claude-quickstarts project, `shell.py` provides sandboxed bash and python and caps their output. The sandbox is the Mac-specific `sandbox-exec`, and its profile is `sandbox/default.sb`. `editor.py` offers view, create, str_replace and insert operations in the scratch directory. A third tool, `open_app.py`, runs `open -a ...`.

The shell sandbox does not make the agent as a whole safe. Anthropic warns that there are no safeguards against the agent deleting or overwriting important data or opening and operating any application, and says to run it inside a disposable macOS VM.